**Fifteen years drafting agreements here. Does Claude for Word actually understand legal structure, and can I trust the output without a second look?**

On structure, yes. Claude for Word, Anthropic's add-in for Microsoft Word on Pro, Max, Team, and Enterprise plans, recognizes common document patterns. These include multi-level legal numbering, defined terms, cross-references, and standard contract structures.

Skipping the second look is a different matter, and the answer there is no. You should verify that what Claude produces matches your specific requirements and your firm's standard positions. Recognizing a standard contract structure doesn't guarantee that a clause reflects the position your firm takes. The clickable citations in Claude's answers help with checking, because each one navigates straight to the section it refers to.